**Roughly 200 projects planned and tracked with Claude**

Across roughly 200 active and proposed projects, one family-owned seafood company has Claude produce initial project plans from charters and requirements that have already been approved. Claude also generates status reports there, and it surfaces risks and issues that go directly into RAID logs kept in monday.com. The people directing this work are product managers at Cooke, as Anthropic reported on August 20, 2026.